Halfway through a planning session, a product owner realizes that her first draft of a customer onboarding application is missing data about referrals and has one stage that is too broad. She does not want to start from a blank page. The draft was made with the Pega Blueprint connector, which lets Claude call Pega Blueprint, an AI-powered application design tool, via MCP. Because generation happens through a single tool call, Claude can iterate in dialogue with her. It can refine the stages, expand the data model, or reframe the workflow, and then regenerate the design as the conversation evolves. She explains the missing referral data and the oversized stage in the chat, and Claude calls the Blueprint tool again to produce an updated design.